David Horn leads AI at Brex, the spend management and corporate card platform that uses Claude in Amazon Bedrock. In Anthropic's case study on Brex, he separated the company's current work from its goal. "Like many companies, we're enhancing our existing workflows by adding AI capabilities," he said. He called the future that Brex is building toward "more transformative": customers won't need to navigate Brex's traditional interface at all, and will instead have conversations with an AI that understands their needs and handles the financial operations automatically.